Joaquín keeps his company's configuration in version control and applies it with a Rust tool. The tool already covers most organization-wide settings of the company's Anthropic account, but one group still sits in a hand-typed note that nobody remembers to refresh.

That group is the organization's compliance settings, which the Anthropic Rust SDK reaches through the beta resource `client.beta().organization().compliance_settings()`. It has two methods on one path, `/v1/organizations/compliance_settings`:

| Method | HTTP verb | Awaited result |
| --- | --- | --- |
| `retrieve(ComplianceSettingRetrieveParams)` | `GET` | `BetaComplianceSettings` |
| `update(ComplianceSettingUpdateParams)` | `POST` | `BetaComplianceSettings` |

His tool reads the current values with `retrieve` and changes them with `update`. Both calls return the same type, so one function can print either result. The parameter types use the singular `ComplianceSetting`, while the return type uses the plural.